# Worked example: Rovo Max turns a Jira board into an Instagram reel

Rovo Max is an early-access mode of Rovo Chat, Atlassian's in-app assistant, and Claude is behind it. Given a goal rather than a task, it keeps working until it gets there. Anthropic's case study of Atlassian describes an internal demo that shows this in practice.

**The request.** Someone gave the agent a Jira board and asked it to "create me an Instagram reel" for everything the team had shipped.

**The constraints.** The agent could not access Instagram and had no built-in means of making a video.

**What the agent did.**
1. It read the board.
2. It followed the linked context through Teamwork Graph, Atlassian's connected map of the billions of objects across a customer's apps.
3. It pulled in connected Figma designs and Google Docs.
4. It found libraries for generating video and wrote its own script.
5. It produced a reel with the right announcements.

**Where it stopped.** The only halt came when the agent needed an Instagram account, which a human supplied. "All of that is powered by Claude," said Sherif Mansour, Atlassian's Head of AI.

**Why this kind of task is hard.** The case study says that trust is hardest to earn on complex, long-running tasks, because a wrong answer compounds the longer an agent works. Trust depends on how agents are deployed, what they can access and what they return. Rovo Max itself runs in a managed environment where admins control packages and network access.

**The wider setting.** This was one internal demo. Across Atlassian's customers, the case study counts more than 5 million agents run in business workflows in a single month, a rising figure, with Claude driving the most complex of them.